**Q: What does "blast radius" mean for an AI agent?**

Blast radius measures the potential damage if something goes wrong. That is the definition in Anthropic's Zero Trust for AI agents guide, which introduces it as part of the new terminology needed to extend cybersecurity to agentic systems. The guide gives two contrasting examples based on an agent's access. An agent with read-only access to a single database has a small blast radius. An agent with administrative access to cloud infrastructure has an enormous one.